**What the Claude Office add-in needs to build a Vertex gateway path**

A native Vertex AI request path contains a project and a region:

```
/projects/{project}/locations/{region}/publishers/anthropic/models/{model-id}:rawPredict
```

Claude for M365 constructs that path itself when it talks to an LLM gateway in the Vertex format, so an IT team has to supply `gcp_project_id` and `gcp_region`. The gateway address also has to carry the API-version segment, as in `https://litellm.example.com/vertex_ai/v1`, and it goes in `gateway_url`. All three conditions apply whenever the manifest sets `gateway_api_format: vertex`.